Twelve tools come with the connector that links Claude to the Airwallex Platform. Four have names beginning with "list": `list_transfers`, `list_beneficiaries`, `list_global_accounts` and `list_payment_links`. The "create" pair is `create_transfer` and `create_payment_link`, the "simulate" pair is `simulate_transfer_result` and `simulate_create_deposit`, and the "get" pair is `get_fx_quote` and `get_balances`. The last two are `search_public_docs` and `read_integration_best_practices`. Together they make up the tool list of the Airwallex Developer Model Context Protocol (MCP) server in the Claude marketplace.